Before a web page can render a real Zoom meeting in its own layout, its JavaScript needs the right import and a client object. The import is `import ZoomMtgEmbedded from '@zoom/meetingsdk/embedded';`, and the client comes from `const client = ZoomMtgEmbedded.createClient();`. These two statements set up Zoom Meeting SDK Component View, as shown in the "Custom Meeting UI (Web)" guide of the partner-built Zoom plugin in Anthropic's anthropics/knowledge-work-plugins repository.